**Two machines sit behind the same proxy. With `--cloud`, one says "Couldn't verify your organization's policy" and the other says "Cloud sessions aren't available:" with a proxy 403. Are these separate problems?**

They may be the same failure reported by different Claude Code versions. Before v2.1.296, a failed request for the organization's cloud-session policy printed `Couldn't verify your organization's policy for cloud sessions`, with no specific cause. From v2.1.296, starting, resuming, or messaging a cloud session from the shell prints `Cloud sessions aren't available:` followed by what failed, such as a proxy refusing with HTTP 403.

Compare the two versions first. Newer versions still show `Couldn't verify` while the policy request hasn't finished, and for in-session commands such as `/teleport` or `/web-setup`.